`prev_page` is a pagination cursor returned when listing Claude Managed Agents sessions, alongside the `next_page` cursor. It provides backward pagination on this endpoint:

```
GET /v1/sessions
```

Passing the `prev_page` value as the `page` parameter of the next request returns the previous page of sessions. The endpoint gained this support on June 30, 2026.